**Q: Besides `type`, what can I set on a computer use or browser use entry in the Claude Messages API `tools` array?**

Those entries are client toolsets (one entry declaring a fixed set of Anthropic-defined member tools), and they have three optional fields:

- `configs` adjusts individual members, keyed by member name.
- `cache_control` sets a prompt-cache breakpoint. It goes on the entry only, never on a member inside `configs`.
- `allowed_callers` accepts only `["direct"]`.

This example enables the browser toolset's `javascript_exec` member and sets a breakpoint:

```json
{
  "type": "browser_toolset_20260801",
  "configs": {
    "javascript_exec": { "enabled": true }
  },
  "cache_control": { "type": "ephemeral" }
}
```

The same three fields apply to `computer_toolset_20260801`. Neither entry takes a `name`.